`MCP_TIMEOUT` is an environment variable that arrived in Claude Code 0.2.41, released on April 2, 2025. It made the startup timeout for MCP (Model Context Protocol) servers configurable, so a user could set how long Claude Code allowed a server to start. The same release also stopped MCP server startup from blocking the launch of the app. Running `claude --version` shows which version of Claude Code is installed.